Marta, who organizes a choir, has two annoying PDFs. One score has its first page turned the wrong way. The other asks for a password each time it is opened, and she knows the password but is tired of typing it.

The `pdf` skill in Anthropic's research-agent demo (anthropics/claude-agent-sdk-demos) handles both with the command-line tool qpdf. In `--rotate=+90:1`, the part before the colon is the 90-degree rotation and the part after it is the page, here page 1. Removing a password requires supplying it: `--password=` carries the existing password, and `--decrypt` writes the result to a new file.

```bash
# Rotate page 1 by 90 degrees
qpdf input.pdf output.pdf --rotate=+90:1

# Remove password
qpdf --password=mypassword --decrypt encrypted.pdf decrypted.pdf
```

Marta replaces `mypassword` with her own password.